**Q: If we buy Claude through a reseller, how would we know its staff are competent, and who helps us when we have a technical problem?**

Anthropic's reseller program for the Claude Partner Network addresses both points. On competence, a partner's employees can build expertise with Claude and earn certification through Anthropic Partner Academy. Anthropic says certification gives customers confidence in a partner's ability to make Claude work for them. On technical problems, the program offers what Anthropic calls structured support: partners provide technical support to their customers, backed by Anthropic. Anthropic describes the result as businesses being able to find and work with partners that are trained, certified and supported by Anthropic.